**Overlapping runs of the pr-review-crew hard gate**

The hard gate (`gate.yml`) in Anthropic's pr-review-crew quickstart, which sets the `review-crew / people` check through your own GitHub App, can have two runs going at once for the same head commit. Whichever posts last sets the check. A gap of a few seconds separates reading approvals from posting, and in it two things can go wrong: a dismissed approval can still count until the next review event, or a waiting check can land after the result. The next event sets it right.